**Q: I'm fairly new to this. If a subagent in Claude Code reads a file or page containing planted instructions, has Anthropic done anything about that route of attack?**

It has. What you describe is called indirect prompt injection: the hostile instructions don't come from the user but arrive inside content that the agent reads. Claude Code 2.1.210 hardened the Agent tool against indirect prompt injection via content that a subagent read. The change therefore targets the path you are asking about, where the injected text enters through a subagent's reading. The changelog's word is "Hardened", and its entry doesn't describe the mechanism or claim that the attack is impossible.